**Two fields with the same value**

Lena maintains a nonprofit's volunteer-management scripts. After removing a volunteer from the group's Anthropic organization, she sees the same identifier twice in the reply and cannot tell which copy her code should store.

The response of the Claude API's Remove User endpoint (`DELETE /v1/organizations/users/{user_id}`, a beta organization endpoint) contains both `id` and `user_id`. The `id` field holds the ID of the User, but it is deprecated, and code should read `user_id` instead. Since `id` always has the same value as `user_id`, switching changes nothing in the data she records. In Python, with the parsed JSON response in `body`, the change is one line:

```python
# before: removed = body["id"]   (deprecated)
removed = body["user_id"]
```